Insurance adjusters using a claim-summary tool see a generic "could not start" banner when a large claim fails to launch. The developer wants to replace it with checks that run before the request is sent.

The tool creates Claude Managed Agents sessions (beta) with `initial_events`, the opening events passed at creation. These four conditions cause the create request to be rejected:

| Condition | Status |
| --- | --- |
| More than one `user.define_outcome` event | 400 |
| A `user.define_outcome` event without a `rubric` | 400 |
| More than 100 file-sourced `document` content blocks across the whole list | 400 |
| A request body over 32 MB | 413 |

The 100-block limit counts across all events together, so spreading a claim's files over several messages does not avoid it. A 413 points to body size, while these 400s point to the outcome event or the document count. A failed validation creates no session.